**Q: If I hand Claude a textbook page, everything on it carries over into the handouts and slides, right?**

Not necessarily. Some parts of the page may be left out. Claude Academy's plate tectonics example, made with Claude Opus 5.5 in Claude Cowork, shows two omissions. The textbook's "Careers in Geology" box was left out of all versions because it wasn't part of the standard the teacher had named. The small inset map from the original diagram was dropped from the simplified redraw on slide 4 because it didn't reproduce clearly enough to include. Both omissions were reported in the short note that came with the files, so read that note to see what didn't make it in.